**The Monitor tool and dynamic `/loop` schedules in Claude Code**

Monitor is a Claude Code tool that runs a background script and streams each line of its output back. In a session where Monitor is available, Claude may use it directly when you ask for a dynamic `/loop` schedule, meaning a loop with no interval supplied. Monitor avoids polling altogether, and it is often more token-efficient and more responsive than re-running a prompt on an interval.